**Does it matter where SKILL.md sits in the folder I upload to the Claude Skills API? Mine is at `project/skills/finance/SKILL.md`.**

It matters, and that location is too deep. When you upload a custom Agent Skill, `SKILL.md` must be at the upload root or at the top of a single enclosing folder. These two paths qualify:

```text
SKILL.md
financial_skill/SKILL.md
```

A Skill bundle is a directory holding that `SKILL.md` file plus any supporting scripts or resources. The file needs YAML frontmatter with a `name` and a `description`:

```yaml
---
name: finance
description: Helps with financial analysis.
---
```

In your case, upload the `finance` directory itself rather than the whole `project` tree, so that only one folder encloses `SKILL.md`.